A freelance translator has just finished a large contract and no longer needs a paid AI assistant. She signed up for Claude Pro months ago and wonders whether she has to wait for some renewal window before she can stop paying. She doesn't. A Claude Pro, Max, or Ultra subscription can be cancelled at any time. What matters is where she originally subscribed, because the cancellation steps belong to that platform. A plan bought on the web at claude.ai or in Claude Desktop is cancelled under Settings > Billing. A plan bought in Claude for iOS or Claude for Android is handled on that device, starting from "Billing" in the app's side menu. Since she subscribed on her laptop's browser, she follows the web steps, at least 24 hours before her next billing date to avoid another charge.